**Interview practice: running code and chaining tools on the Claude API**

**"A data team wants Claude to run analysis code, and nobody wants to maintain a sandbox. What do you recommend?"**

I would pick the code execution tool. It exists for code that must run in a sandbox the developer doesn't want to manage. The container is Anthropic-hosted and already includes file and bash sub-tools.

**"Why not the bash tool?"**

The bash tool is client-side. Claude emits shell commands, and the developer's harness, meaning the application code that handles tool calls, has to execute them. That puts execution back on the team. Code execution involves no client-side execution at all. The bash sub-tool inside its container is part of the hosted environment.

**"What is expensive about standard tool use?"**

Each tool call is a round trip with four stages: the call, the result landing in Claude's context, Claude's reasoning about it, and the next call. Three sequential actions, such as reading a profile, looking up orders and checking inventory, mean three of those trips. Each one adds latency and tokens, and most of the intermediate data has no later use.

**"When would you switch to programmatic tool calling?"**

Programmatic tool calling (PTC) has Claude compose the calls into a script that runs in the code execution container. I look for either of two signs. One is a long chain of sequential tool calls. The other is a tool that returns large intermediate results, which I want filtered before they reach the context window.

**"How does PTC change the token cost?"**

Token cost follows the size of the script's final output. The intermediate results don't drive it, so a script that reads many large records and returns a short summary has a token cost that scales with the summary.